**Seeing form entries as they are filled**

Gareth coaches a youth football team and has a tournament registration form in PDF format, with fields for the club name, contact details and squad size. Last season an entry ended up in the wrong box, so this time he wants to watch the form while it is completed.

The PDF Viewer plugin for Claude has a command for this job:

```
/fill-form
```

According to the plugin's listing on the Claude marketplace, `/fill-form` will "Fill PDF form fields interactively with live visual feedback". Two parts of that description matter to Gareth. The filling is interactive, so he takes part in it, and the feedback is live and visual, so he can check the form as its fields are filled. PDF Viewer also lets users download the annotated copy afterwards, which gives him a file to send to the organisers.